A research engineer at a university lab, Tobias, has found the Docker Compose quickstart for an Anthropic MCP tunnel, the connection that links Claude to a private MCP server. He would rather have one command take him through the whole setup than work through each part by hand.

The MCP Tunnels plugin in the Claude marketplace provides that command. With the plugin installed, Tobias runs:

```
/create-docker-mcp-tunnel
```

According to the plugin's listing, this command drives the Docker Compose quickstart end to end. It fits what Tobias wants because its scope is the full quickstart, from certificates and proxy config to cloudflared and a verifiable sample server. All of this serves the purpose that the MCP Tunnels plugin states, which is connecting Claude to a private MCP server.